A Messages API caller on Amazon Bedrock who wants adjustable token spending from a Claude Fable model finds Claude Fable 5.1 and Claude Fable 5 listed, but not Claude Fable 5.2. On Microsoft Foundry (hosted on Azure), none of the three is listed. All other cloud platform and API combinations that offer the control list Claude Fable 5.2, 5.1 and 5 together. That control is the effort parameter.